**My board wants staff trained before we roll out Claude, and most of us are new to AI. Is there something made for nonprofits?**

The AI fluency for nonprofits course is built for this audience. It covers three areas: responsible AI adoption, practical use examples and organizational implementation guidance. That last topic bears directly on your board's question of how to roll Claude out across the organization.

The course includes a shareable completion badge, which staff could show to the board once they finish. For further ideas after training, Anthropic's use case library has nonprofit examples such as AI policy templates and grant planning, and the help center offers additional guidance.